# Decision guide: `advisory` or a rule's `if` for a Claude Approvals classifier

A classifier in Claude Approvals, such as `claude/code_review` or `repo/change_risk`, runs on a pull request and gives an answer. A rule in `.claude/approvals.yml` can list it under `advisory` or read it in an `if` condition.

**You want the classifier to run, with no effect on the rule.** List its name or call under `advisory`:

```yaml
  - purpose: "Review source changes."
    paths: ["src/**"]
    advisory: [claude/code_review, repo/change_risk]
```

**You want the rule to apply only for certain answers.** Read the classifier in the rule's `if`, for example `"repo/change_risk <= medium"`. This carries a risk: if the comparison has no answer, the **Claude Approvals** check fails regardless of who approves, unless a different part of the condition settles the outcome.

**You want Code Review's automatic reviews to continue.** Either route works. Put `claude/code_review` under `advisory` or read it in an `if`, in a rule whose `paths` match the files to review.

**The rule names a classifier and has an `if`, or is in observe mode.** Give that rule a `verdict` as well. Observe mode shows what the rules would decide without enforcing them.

**You are watching cost.** Advisory classifiers can be billed. A `repo/` classifier is billed for every run. With `claude/code_review`, a review can be billed at each push, including where Code Review is turned off or set to review less often.

**You want fewer repeat runs.** Add a condition for the classifier under `reuse` in an enforced rule, so that Approvals can reuse its earlier review or answer after a push. Some pushes can still lead to a new review that is billed.